Enabling `workflows` in the `multiagent` block of a Claude Managed Agents (beta) agent grants an ability and does not launch anything. The agent may then start workflow runs, background programs that run many agents and combine their results, and it picks the moment itself. You steer that decision with a line in the system prompt. Create the session the usual way, describe the job in a `user.message`, and, if you want a run for that job, say so in the message. The setting belongs to the `multiagent_20261001` type, which Amazon Bedrock does not offer.